**Q: I've used `.claude/commands/` for a while. A Claude Code skill is just one markdown file like those, isn't it?**

It isn't. A Claude Code skill is a directory, and `SKILL.md` is only one of the things it can contain. Next to `SKILL.md`, the directory can hold templates that Claude fills in, example outputs showing the expected format, or scripts that Claude executes as part of the workflow. The legacy `.claude/commands/` format was a single flat file, which meant everything had to live in the prompt itself. Anthropic's April 7, 2026 guide to Claude Code subagents draws this contrast while explaining skills, which are defined once in `.claude/skills/` and serve as a reusable interface for multi-step workflows that run repeatedly.